**Q: What have lawyers actually been doing with Claude Cowork?**

Mostly the document work that takes up their time, according to Anthropic's page for its on-demand webinar "How legal teams put Claude to work". Anthropic says that over the few months before the session, both in-house legal teams and law firms had put Claude Cowork to work on "the documents that eat the week". It lists four tasks: contract review, redlining (marking up proposed changes to a document), extraction and drafting. That stretch of use, in Anthropic's account, produced a clearer picture of what AI adoption looks like in legal.